A saved `updated_at` cursor in the Compliance API chat list (Claude Enterprise) does not hide older chats for good. Three changes place a chat ahead of it again: a new message, a move into or out of a project, and deletion in claude.ai. A rename or another edit carries no such guarantee. Because chats come back, process them idempotently, so that a repeat of the same chat `id` does no harm. When a returning chat has `deleted_at` populated, record it as deleted, not updated, since no content remains to fetch.